Promising ideas from a long multi-round attack on a mathematics problem still have to become rigorous arguments. In the math-proof plugin for Claude Code, a result qualifies for that treatment when it has a concrete route to the goal, for instance a specific construction or a named lemma chain. It is then sent out with the full thinking budget as "Route: [the route]. Write the full rigorous proof." To pick routes, the judge sub-agent consults the problem, its notes, the draft `DIR/proof.md` in the run directory, the last round's results and the claims ledger. This commit step is the SELECT BRIEF of `/math-proof:siege`.